A data analyst named Mei presents a Python notebook to colleagues, and each run shows a log message from the Anthropic Python SDK about her API key shadowing other credentials. She worries that something is misconfigured and has been clearing the output by hand before every demo.

Her setup is fine. When `ANTHROPIC_API_KEY` is set, the SDK logs a one-shot notice that the key shadows profile and federation auto-discovery. The notice is expected whenever an API key is set, and it is harmless, including for people who authenticate with the `ant` CLI or workload-identity federation. To quiet it, Mei raises the level of the logger that emits it to `ERROR` before creating the client:

```python
import logging
from anthropic import Anthropic

logging.getLogger("anthropic.lib.credentials._auth").setLevel(logging.ERROR)
client = Anthropic()
```